**Q: Why would a captured Claude API request have no thinking blocks for the preserved-thinking check to look at?**

Preserved thinking, on models such as Claude Fable 5.1, compares each replayed thinking block's `signature` with the conversation you sent. Three situations leave it nothing to compare:

1. The request is the first of its conversation, which by definition replays nothing.
2. The model uses adaptive thinking and answered a short turn with no thinking block at all. Claude Fable 5.1 at its default effort often does this.
3. Your harness strips thinking blocks before sending.

In each case the request can't reveal a break, so a test set dominated by such requests can look clean even when your code rewrites earlier turns.